At a ski-rental company, finance wants Claude usage to go through the Amazon account that already covers everything else. The PHP developer building the equipment-advice chat therefore has AWS credentials to work with and needs a client that accepts them.

`MantleClient` is the class in the Anthropic PHP SDK (`anthropic-ai/sdk`) for the Messages-API endpoint on Amazon Bedrock. It reads AWS credentials from the environment, and that requires one extra package:

```bash
composer require aws/aws-sdk-php
```

The region is passed as the named argument `awsRegion`:

```php
use Anthropic\Bedrock\MantleClient;

$client = new MantleClient(awsRegion: 'us-east-1');
```

Model IDs on Bedrock carry an `anthropic.` prefix, as in `'anthropic.claude-opus-5-5'`. Through at least SDK version 1.22.0, `MantleClient` has no `->beta` and doesn't take `StructuredOutputModel` classes, so tool use needs a manual loop and structured output needs a raw schema.